Marcus, a product liability litigator, finishes with one client at noon, turns to another after lunch, and ends the day on general practice questions that belong to no client at all. He needs to tell Claude which context applies each time.

Anthropic's `litigation-legal` plugin handles both moves through one line, `Active matter:`, in the practice-level CLAUDE.md, the file that holds his practice profile. After lunch he runs:

```
/litigation-legal:matter-workspace switch vendor-xyz-nda
```

The `switch <slug>` subcommand sets the active matter by updating that line, where the slug is the matter's short hyphenated name. At the end of the day he runs:

```
/litigation-legal:matter-workspace none
```

This detaches from any matter by setting the line to `none — practice-level context only`, so that work continues at practice level with no matter selected.